**Q: I want to move a managed device's Claude Desktop configuration into the Admin Console. A colleague will do the import. Is the redacted export safe to send as is?**

Review it first. In third-party deployments, Claude Desktop v4.23118.0 (2026-11-05) added a "JSON config (redacted)" export to Setup on managed devices, meant for importing into the Admin Console. It masks the values of API key, token and header settings. That masking covers those settings, so check the URLs, arguments and text fields yourself before sharing the file with your colleague.